**Does a resumed stream pick up at the exact character where it paused?**

*I expected that resuming a Claude stream cut off at "An ind" would begin with the rest of the word. What actually arrives first?*

The interrupted block arrives again from its start. In the Resumable Messages beta, each `content_block_delta` has a `replayed` field that separates old output from new: `true` means the paused response already returned it, and `false` means it's fresh.

```sse
event: content_block_delta
data: {"type": "content_block_delta", "index": 0, "replayed": true, "delta": {"type": "text_delta", "text": "An ind"}}

event: content_block_delta
data: {"type": "content_block_delta", "index": 0, "replayed": false, "delta": {"type": "text_delta", "text": "ex speeds up"}}
```

If "An ind" is already on the user's screen, skip the replayed delta in your display and render from "ex speeds up". The skip applies only to output you've already shown.